An IT helpdesk bot uses both Claude Fable 5.2 and Claude Sonnet 5.5. While testing whether earlier reasoning survives across turns, its developer reuses saved configurations and gets failures on both models. The Claude Fable 5.2 requests set the thinking type to `enabled`, and the Claude Sonnet 5.5 requests set it to `"between_tools"` alongside `block_binding`.

Both models run the preserved-thinking check, which requires the conversation before a replayed `thinking` block to be unchanged, and `block_binding` sets how a mismatch is handled. The thinking type explains each failure. `enabled` is a 400 on Claude Fable 5.2, and Claude Sonnet 5.5's `"between_tools"` type rejects `block_binding`. On a model that runs the check, the type to pair with it is `adaptive`:

```json
"thinking": {"type": "adaptive", "block_binding": {"prefix_mismatch_behavior": "drop_block"}}
```

The request also needs the beta header `anthropic-beta: thinking-binding-controls-2026-08-01`.